A father whose young daughter has a family history of chronic illness asks a friend in medical research whether her generation is likely to have better treatments than his. The friend mentions a forecast from Professor Joseph Powell of the Garvan Institute. Powell said the acceleration from the intersection of genomics and AI had made him confident that, by the time his son, then in primary school, is an adult, "we will have effective treatments available for the vast majority of diseases that affect society today." The friend is careful to frame it as one researcher's prediction. Powell gave it in Anthropic's customer Q&A about Garvan, where he also described using Claude to move from genetic findings to potential therapies.